# Reading port scan results for a self-hosted Claude Managed Agents host

A scan from a neighboring machine can report up to three ports on a self-hosted Claude Managed Agents server that keeps the default port numbers. This guide interprets each one.

**8400 answers.** API requests arrive here, and the console webpage shares the port unless you turned the console off. The default is `127.0.0.1:8400`, which a neighbor cannot reach, so look for a cause:

- The server setting `server.addr` names another address.
- Under the Docker Compose stack, `CMA_PUBLISH_ADDRESS` in `.env` publishes the port somewhere other than the host's loopback address, `127.0.0.1`.
- Docker Engine is older than 28.3.3. Some earlier releases let machines on the host's local network reach a port published on loopback. Run 28.3.3 or later.

If the console page loads for the scanner, that is expected: anyone who can reach the port can load it. Doing anything in the console requires signing in through your identity provider.

**9464 answers.** Someone turned on the Prometheus metrics endpoint, which is off by default. Its default address, `localhost:9464`, is limited to the same machine. The endpoint asks for no credential, so the scanner can read it as easily as your monitoring system can.

**8410 answers.** This opt-in listener serves the egress gateway, an optional proxy between your sandboxes and the internet. By default it listens on every interface. It does demand the gateway's key, but the traffic is plain HTTP and the responses contain stored credential values. Both the Compose stack and the server Helm chart admit only the gateway. On a server started any other way, an answer to a scanner that isn't the gateway means you still have to add that restriction.